The `cma-server` Helm chart, shipped in the release archive of self-hosted Claude Managed Agents, applies the database schema and then keeps two servers running behind a Service in the namespace `cma-server`. Its companion in the archive is the `cma-sandboxes` chart, and the pair runs the whole stack on a Kubernetes cluster. Neither chart includes the database. You provide PostgreSQL yourself, at version 16 or later, in a location that the cluster can reach.